**A successful HTTP response does not mean valid marketplace content**

A pipeline that checks only for HTTP errors will miss bad plugin marketplace content when it validates through the Plugins API in a Claude Enterprise organization. The request succeeds when the content has problems, and it succeeds even if the archive or repository was entirely unreadable. The signal to read is in the response body, where `valid` is `false` in that case. Whether you called `validate_archive` or `validate_repository`, the body has one shared format, whose `type` is `plugin_marketplace_validation_report`.